Agent view in Claude Code, introduced by Anthropic on May 11, 2026, helps users see what shipped. Anthropic says that two elements together make it easy to scan which sessions produced a pull request: the status indicators on each row of the session list, and the title shown in peek, the view of a selected session's last turn.